Every Sunday evening, a secondary school teacher tries to divide the coming week into chunks for marking, lesson planning and parent emails. He already records his obligations in Todoist, but turning a long list into a schedule takes him a while. The Todoist plugin in the Claude marketplace is described for this kind of work. According to its listing, the plugin lets Claude assist a user in managing productivity and time blocking, which is the practice of reserving stretches of time for particular work. The listing names three ways Claude does this: searching the user's current tasks, completing them, and general management of tasks in Todoist. With the plugin added, the teacher could ask Claude to search what he has open and help him plan around it.